**Turning Claude's reasoning off or on in a Messages API request**

A developer who wants Claude to skip its pre-answer reasoning in the Messages API has to ask for that, since the feature, called thinking, starts out enabled. The request sends `thinking: {"type": "disabled"}`, which works only if the chosen model accepts the `disabled` value. The opposite need arises wherever thinking is off by default: there, including the `thinking` parameter in the request is what enables it.